**Is there a ready-made Claude walkthrough for figuring out why our cloud bill went up?**

Yes. Claude Academy has a use case called "Find the cloud cost anomaly." It is filed under Engineering, runs in Claude Cowork, and is listed at about 10 minutes. What you get at the end is a cost-anomaly report answering three things: where the bill jumped, why it jumped, and who owns the fix. The walkthrough covers connecting tools such as Snowflake and Datadog, preparing a working folder with your billing export, running a prompt that compares the month against a trend, and then turning the analysis into a reusable skill and a scheduled task.